**Where do work items in a self-hosted environment come from?**

*I've been poking at the Claude API's beta work endpoints, and I thought a work item only shows up when a session first starts. Is that the whole story? And does something push them to my worker?*

Session creation is one of two triggers. Work items are queued when sessions are created, and also when a long-dormant session receives new messages. A session that has been idle for a long time can therefore produce queued work again.

Delivery is by polling rather than push: the environment worker polls for work and executes it in a self-hosted sandbox. In the API, each work item is a `BetaSelfHostedWork` object, the resource that represents one unit of work in a self-hosted environment.